# How tool permissions work for personal connectors in Claude Tag

Personal connectors are the tools a member adds to their own claude.ai account, such as a calendar or email. Claude Tag can use them for a task that the member asks for in a Slack channel. Consent has two layers. The first is the prompt Claude shows in the thread, where the member chooses **Allow**, **Allow with review** or **Don't allow**. Once the member picks either of the first two, Claude does not ask about every tool it uses. The second layer takes over at that point: each tool's permission decides what Claude does with that tool in the channel thread.

**Always allow** is set by the member under **Tool permissions**. Claude uses such a tool without asking.

**Needs approval**, when the member sets it, does not produce a prompt in a channel thread, despite its name. Claude uses the tool without asking when it helps with what the member asked for. Auto mode stops actions that look risky or uninvited, such as creating a ticket the member never requested. Auto mode in Cowork treats the setting the same way.

**Always ask** has two meanings, depending on who set it. If the member set it, Claude doesn't use the tool in the channel thread. If an Owner set it for the whole organization, Claude asks the member before each use, in a prompt only that member can see. The Owner's version of this setting was previously called **Needs approval**.

**Blocked** has one meaning. Claude doesn't use the tool, whether the member blocked it or an Owner blocked it for the whole organization.

Among these permissions, only the Owner-level **Always ask** produces a prompt before each use in a channel thread.